**Our legal team won't sign Anthropic's standard HIPAA agreement as written. Is there another route to HIPAA-ready Claude API access?**

Yes. If your organization requires a negotiated or custom Business Associate Agreement (BAA), contact the Anthropic sales team at https://claude.com/contact-sales. On that path, Anthropic executes the BAA and enables HIPAA readiness for your organization. The other route, self-serve enablement in the Claude Console for eligible organizations, uses Anthropic's standard BAA, so it doesn't fit when the terms need negotiating. One condition blocks both routes: an organization can't turn on HIPAA readiness if Anthropic has a record that it doesn't process protected health information (PHI).